`thinking.type: "enabled"`, sent with a `budget_tokens` value, turns on extended thinking in the Claude Messages API. Extended thinking is a legacy feature that gives Claude a fixed number of tokens to think with, and it is deprecated. Support stops before Claude 4.7: that model generation and every later one rejects a request containing this setting and returns a 400 error. Adaptive thinking is the recommended alternative, and Anthropic provides a migration guide for moving requests over to it.